**Bare `ant apply`: scope and field handling**

Bare `ant apply`, meaning the `ant` CLI command (1.30.0 or later) with no path, reconciles each file tracked in `claude-lock.json`, the lockfile of managed Claude API resources.

```bash
ant apply
```

At a terminal it additionally lists untracked resource files under the lockfile's directory and offers to add them. Fields follow three rules. A field deleted from a file is cleared on the resource if the API allows clearing it. A field the API can't clear keeps its value. A field you never set keeps its value too.